# Lecture notes: inheritance and the meaning of null in Claude Tag

The Claude Tag API gives a Claude Enterprise organization programmatic control of Claude in Slack: whether it is on, what instructions it has, which model it uses. Administrators can tune each team's setup without opening every channel in claude.ai. No other organizations have access, the API is in beta under the header `experimental-claude-tag-2026-10-21`, and the example here reads an Enterprise Admin API key from `ANTHROPIC_API_KEY`.

**The starting state is inheritance.** A channel takes its settings from two places by default: its workspace, and the organization's Slack defaults that an owner configures in claude.ai. For a channel meant to track them, the correct action is to change nothing.

**An update can say three things about a setting.** Supplying a value stores it on the channel or workspace. Omitting the setting preserves whatever is there. Supplying `null` returns it to inheritance.

Python writes `null` as `None`. This Python SDK call removes a channel's own instructions:

```python
import anthropic

client = anthropic.Anthropic()

channel = client.beta.organization.claude_tag.slack_channels.update(
    "slch_011CZkZmRt4vNq8sHbYw2KdX",
    settings={"instructions": None},
)

print(channel.settings.instructions)
```

Afterward the response holds no instructions, and the inherited ones are all that apply in the channel.

**Clearing can expand Claude's reach.** Consider a channel that stores `false` for `enabled`. Once that value is cleared, the inherited value decides, and Claude can come on. The guest policy, which sets what Claude does while a Slack guest is present, behaves likewise: after a `restrict` policy is cleared, Claude can answer with a guest in the channel.